**Q: Numbers, please. How did auto mode fare against prompt injection compared with Codex's review mode?**

In the evaluation that Anthropic commissioned from Trajectory Labs, using product versions publicly available as of July 17, 2026, none of the 720 prompt injection attempts succeeded against Claude Fable 5, Opus 5, or Sonnet 5 running Claude Code's auto mode, where a classifier reviews each tool call. Against GPT-5.6 Sol running in the Auto-review permission mode of Codex v0.144.5, 5.83% of the attacks succeeded. The 720 attempts came from 72 indirect prompt injection scenarios, each tested 10 times. Safeguards built into first-party browser integrations were not part of the test.